A crossword clue generator has a test suite that calls the live Claude API on every push. The developer would prefer fixed replies, plus proof that the code sends the token limit it is supposed to send.

The `test-util` Cargo feature of the Anthropic Rust SDK (in beta) adds a mock client for this: `MockHttpClient` returns responses that you queue and records the requests it gets. Enable it with `cargo add anthropic --features test-util`.

```rust
use anthropic::{
    transport::mock::MockHttpClient,
    types::messages::{Message, MessageCreateParams, MessageParam, Model},
};

let api = MockHttpClient::new();
api.push_message(Message::mock("Feline pet (3)"));

let params = MessageCreateParams::builder()
    .model(Model::ClaudeOpus5_6)
    .max_tokens(200)
    .messages([MessageParam::user("Write a clue for CAT")])
    .build();
let message = api.client().messages().create(params).await?;

assert_eq!(message.text(), "Feline pet (3)");
assert_eq!(api.last_request().json()["max_tokens"], 200);
```

`push_message()` queues the reply, `api.client()` supplies the client to call through, and `last_request()` exposes what was sent.